**Q: I run our help desk. When Claude for Government blocks someone because of our proxy's tenant list, will the error tell them which account they should have used?**

It won't. A tenant restriction refusal in Claude for Government never reveals which tenants are permitted, so users will bring that question to you. The allowlist is the value of the `Anthropic-Allowed-Tenant-Ids` header that your network appliance (a forward proxy or secure web gateway) sets on outbound requests. Ask your network administrators to keep a written record of that allowlist alongside the proxy configuration. With the record available, your staff can answer user questions without anyone having to inspect the appliance.